Multiplying EBIT by (1 - Tax Rate) gives Net Operating Profit After Tax, or NOPAT. Adding depreciation and amortization to NOPAT, then taking away capital expenditures and the increase in net working capital, leaves the cash flow that a DCF model discounts. `valuation-methodologies.md`, the valuation reference of the initiating-coverage skill in the equity-research plugin of Anthropic's financial-services repository, calls that result unlevered free cash flow (UFCF).